**Q: Quick one. In Claude Enterprise, do admins have any say over feedback sharing, Cowork, or visual content?**

All three have admin controls. First, administrators configure whether user feedback is shared with Anthropic. Second, they enable and configure Cowork for the organization. Cowork is the desktop agent mode in which Claude creates files, runs code, and automates workflows. Third, they control the visual content generation features through the visual and interactive content controls. These settings sit alongside other Claude Enterprise admin controls, such as the policies for project visibility and sharing.